Grace maintains her company's internal tools. Whenever she finishes a fix in Claude Code, she switches to Slack, hunts for the thread where someone reported the problem, and writes an update. Some days she forgets.

The slack-mcp server handles both kinds of update she needs: it allows Claude to post messages or reply to specific threads. It is an MCP (Model Context Protocol) server, which Claude Code connects to with its built-in MCP client. Grace stops any running Claude Code session, runs `claude mcp add` with a server name of her choice and the command that starts the server, and restarts Claude Code. The connection happens automatically. She can then ask Claude to notify the team when work is complete or to answer in a particular thread.